Months after setup, a legal operations manager finds that her team has changed its stance on a vendor clause. She wants future drafts to reflect the new stance and wonders whether the original configuration is fixed.

It is not. The practice profile of the `ai-governance-legal` plugin, from Anthropic's claude-for-legal repository, improves with use. This file records the team's positions and house style:

```
~/.claude/plugins/config/claude-for-legal/ai-governance-legal/CLAUDE.md
```

She has three ways to update it. She can re-run setup with `/ai-governance-legal:cold-start-interview`, edit the file directly, or tell a skill to record a new position. The plugin also shows her where tuning is due, because its skills tell the user when an output used a default that should be tuned. The configuration survives plugin updates.